**I'm getting `agent.thinking` events from my Managed Agents session with nothing in them, and I never enabled thinking. Bug?**

Both observations are expected. Claude Managed Agents always has thinking on, so there is nothing to enable. Managed Agents sets the thinking configuration itself, and the agent definition has no `thinking` field like the one in a Messages API request.

The `agent.thinking` event is one of the session events. It is how a session reports thinking, and it carries no text, so there is no reasoning to read from it.

You can still tune the amount of reasoning. Set effort on the agent's model; effort changes how readily and how deeply Claude thinks.